**Q: Our vendor gave us one authorization token for their MCP server. If I put it into a Claude for Government connector, it's masked after saving, so it never leaves the admin side, correct?**

Not correct. The option for a single token is **Header (shared secret)**, which sends a fixed header, such as your authorization token, with every request to the Model Context Protocol (MCP) server. Claude for Government stores the value securely and displays it as `••••` once you save. However, each member's app receives the value, so the masking doesn't mean the token stays with administrators. Take that into account when deciding which people and products get the connector.